**`org:billing_attribution` and `billing:attribution`**

`org:billing_attribution` is a deprecated scope in Linked billing, which is in beta on Claude Platform. An app's **Permissions** tab in the Claude Console may still list it, and once you remove it, the removal can't be undone. The similarly named `billing:attribution` is the scope that a correctly set up app displays as turned on under **Billing** on that tab.